**Q: We pushed a managed sandbox policy this morning and now Claude Code quits as soon as it launches for our Windows people and a few Linux users. The Macs are fine. What did we break?**

Check whether your managed policy contains this pair of keys:

```json
{
  "sandbox": {
    "enabled": true,
    "failIfUnavailable": true
  }
}
```

With both set to `true`, Claude Code exits at startup in two cases: on native Windows, where Bash sandboxing runs only in WSL2, and on Linux or WSL2 computers missing either the `bubblewrap` or the `socat` package. macOS needs nothing installed.

Install both packages on the Linux and WSL2 machines. For Windows, either move developers to WSL2 or deliver the policy to macOS and Linux computers only. This preparation belongs before deployment.